`run_subagent_as_tool` is a function in `app/subagents.py` of the support-desk example in anthropics/single-agent-loop-kit, part of the v1 change in the "as-tool" example run. It runs a subagent in a fresh context, giving it the subagent's own prompt plus `prompts/subagent_response.md`. When the subagent returns, the function checks the result against the schema file `app/subagent_response.schema.json`.